**Q: I assume one Claude widget can combine data from several of my connected apps, like a dashboard. Right?**

No. Each Claude Home Screen widget can use one app that you have connected to Claude, or websites that you approve. A single widget does not draw on several connected apps. Because some widgets need access to your apps or other information, Claude usually asks for your permission first; Anthropic says "usually," so a permission request is the typical behavior and not a promise for every case. These rules were described when Anthropic announced the widgets, in beta, on December 14, 2026 for iPhone, iPad, and Android Home Screens.